**Q: With the Exotool plugin, Claude does the design and Exotool generates the code. Correct?**

Yes, that is how the Exotool listing in the Claude plugin marketplace divides the work. Claude designs three things in your Exotool account: the app's screens, its logic and its stored data. Exotool then compiles those into two bodies of code, the device-side code and the server-side code. The result is what the listing calls a full-stack PWA, or Progressive Web App. Your part is describing the app that you want. Claude's part is the design, and the compile step from design to code belongs to Exotool.